**Version requirement for `allowedAdminConsoleOrgUUIDs`**

`allowedAdminConsoleOrgUUIDs` is a Claude Code managed setting that names an organization, so that a computer with its own managed settings follows that organization's Enterprise Admin Console while developers keep their API keys. It requires Claude Code 2.1.336 or later. A version before 2.1.336 ignores the setting, and the computer then ignores the Enterprise Admin Console.